The retail README in Anthropic's anthropics/commerce-agents repository lists single test prompts, each run in a fresh session, alongside a description of a good answer. For a storefront reorder, a good answer notes that today's price differs from the price paid before. For a return question, it counts the sample 30-day window from the delivery date, says the window has closed, and opens no return. For a clear product request, it runs one search and shows one card without a clarifying question.